**What happens to the founder's job when a startup is built on AI, in Anthropic's view?**

It shifts from individual contributor to orchestrator. Anthropic makes this claim in the May 14, 2026 article that introduces "The founder's playbook: Building an AI-native startup," writing that "The founder's role is shifting from individual contributor to orchestrator." Put plainly, the founder moves from carrying out tasks personally toward directing how they get done. According to Anthropic, the benefit of the change is that founders can focus on the work only they can do. The article describes the shift as under way, part of the wider way that AI is reshaping how startups are built.